**Showing and dismissing a mod's pane in Claude Code**

A Claude Code mod, a plugin with its own JavaScript code, needs one name to follow a pane through its life: to open it, to recognize it when drawing, and to close it. That name is the `id`, which the mod author chooses. In a `ui.render` hook for a pane, `e.requestId` holds it. Two mods can't have panes open with an identical `id`, so the second mod's attempt is rejected. Opening goes through `$.ui.open` and closing goes through `$.ui.close`:

```javascript
// Show the pane
await $.ui.open({ id: 'hello-tabs', title: 'Hello tabs', focus: true })
// Dismiss it by passing the same name
await $.ui.close({ id: 'hello-tabs' })
```